# Members of `BetaToolUnion`: web, advisor, search, MCP and wait

`BetaToolUnion` is the type that gathers the tool definitions of Anthropic's Claude beta Messages API. Besides the custom `BetaTool` and the bash, code execution, computer and text editor types, it contains several members that serve other purposes.

For the web, the union holds `BetaWebSearchTool20260318` and `BetaWebFetchTool20260318`, next to other versions such as `BetaWebSearchTool20260209` and `BetaWebFetchTool20260309`. An advisor tool appears as `BetaAdvisorTool20260301`. Tool search comes in two types, `BetaToolSearchToolBM25_20251119` and `BetaToolSearchToolRegex20251119`.

`BetaMCPToolset` describes a whole group of tools from an MCP server. One such entry sets the enabled status and `defer_loading` for every tool from that server, and optional per-tool overrides let individual tools differ. The `defer_loading` setting is connected to tool search: on a custom `BetaTool`, a value of true keeps the tool out of the initial system prompt, and the tool is loaded only when tool search returns it through a `tool_reference`.

The wait tool, `BetaWaitTool20261101`, is the one that the model calls when it has nothing to do until a running tool call has a result. It comes with a rule about when to declare it. A developer should include it from the conversation's first request, which keeps `tools` from changing partway through. Omitting it stops being allowed as soon as `messages` contains a `tool_result` with a `status` of `running`, or a later result for the same call: such a request must declare the wait tool.